**Grading in Agent Skill evals**

Grading is the eval step that checks each assertion, a verifiable statement about what an Agent Skill's output should contain or achieve, against the actual outputs of a run. Every assertion receives a **PASS** or **FAIL** together with specific evidence. The evidence should quote or reference the output, as in "Chart title reads 'Top 3 Months by Revenue'", and should not just state an opinion.